**Q: If we archive our old "This is a beta tunnel" MCP tunnel, can we bring it back? And should we revoke its tokens beforehand?**

Archiving is permanent. When replacing a beta tunnel in Claude Enterprise, archive it only after members have moved to the new connectors, the old connectors are removed, and the old installs are stopped.

An Owner (Owner or Primary Owner) does the archiving in claude.ai: they open the tunnel with the old domain and select **Archive** in its three-dot menu. Check the domain so that the new tunnel isn't the one archived. As for tokens, a tunnel with this banner has no connect or setup tokens to revoke first. Its old credentials get deleted from each install afterward.